**Where the eval runs go in a cost-reduction search**

Every probe in an eval-driven search for a cheaper Claude configuration is itself an expense, so it helps to know which parts of the search have a numeric limit and which end on a condition.

Prompt editing has a numeric limit. Its gains are front-loaded: measured on representative benchmark evals, wins appear in rounds 1-2. A plan therefore allots about 3-4 rounds to each model. The allotment may go unspent, since two consecutive variants that fail to beat the incumbent (the current best) beyond the eval's noise band also end the rounds.

Effort reduction has no round count. It stops inside the noise band, the variation that the eval shows between runs.

The model×effort walk, which probes cells made of one Claude model and one effort level, carries its own ending. Each unprobed cell has a projected cost. Once all of those projections sit at or above the incumbent's cost, and the extension trigger that would prolong the walk is quiet, the incumbent is the answer. No external cutoff has to be imposed.

A finished walk often leaves curiosity about cells that were never run. A developer may want to try one more model just for certainty, but the procedure rules out probing "to be sure". It provides a single exception: the declared quality-reference cell, which is the sanctioned way to pay for information outside the walk.

A plan built on these rules has a capped line for prompt rounds per model, condition-based endings for effort and the walk, and the quality-reference cell as its only spending beyond the walk.